`leftArrowOpensAgents` is a Boolean global config key in Claude Code that governs the `←` shortcut. At its default of `true`, pressing `←` on an empty prompt in a session you started in the terminal sends that session to the background and opens agent view. The key is stored in `~/.claude.json`, and `/config` lists it as **← opens agents** when agent view is available.